PeakVI, the scvi-tools model for single-cell ATAC-seq (scATAC-seq) data, works with binary accessibility, in which a peak is either open or closed. For that reason, the PeakVI reference in the scvi-tools skill of Anthropic's Bio-Research plugin binarizes the matrix before training if it is not already binary. Every value above zero becomes 1, stored as `np.float32`, and a second line prints the unique values as a check.

```python
adata.X = (adata.X > 0).astype(np.float32)

# Verify
print(f"Unique values: {np.unique(adata.X.data)}")
```